Priya maintains the automation for a small accounting firm. Months ago she set up a skill through the Claude API, and the firm's procedures have since changed. She wants to add a newer revision under the same skill, so she needs to know which call does that.

The answer is the Create Skill Version endpoint of the Claude API:

```
POST /v1/skills/{skill_id}/versions
```

It creates a new version of the skill identified by `skill_id`. Priya replaces `{skill_id}` with the identifier of her skill and sends the request with the POST method. The path ends at `/versions`, with no version segment after it. The method deserves a check before she sends anything, because the same path called with GET is a different endpoint, List Skill Versions, which lists the versions of that skill.